**Odd one from our logs: the Claude API returned a 5xx and our .NET client gave up without a second attempt, though 5xx is supposed to be retried. Is the status code not the whole story? And what sets the pause between attempts?**

The status code is not always decisive. In the Anthropic C# SDK, an `x-should-retry` response header takes priority over the HTTP status. When the header is present with the value `false`, the SDK doesn't retry, even for a status it would normally retry, such as a 5xx. When the value is `true`, it retries regardless of the status. Check whether your response carried that header.

As for the pause, the SDK waits for the length of time given in the `retry-after` header. Otherwise it uses a short exponential backoff, meaning brief waits that grow between attempts.